`content_sha` is one of four fields in the optional `source` object of the hillclimb v2 `state.json`, used in Claude Platform eval reports. It is a sha256 computed over sorted (relpath, file-sha) pairs. The object as a whole records provenance, and the renderer shows it as a grey header bar in `report.html`.

```ts
source?: {
  path:         string,  // relative path of the data dir
  n_files:      number,
  content_sha:  string,
  generated_at: string,  // ISO 8601
}
```